**Q: Long-time shell user, and this one's new to me. Claude Code stopped a command that used `*` with `not run: a file here has the name of this option`. What does it want?**

As the wording says, a file in the current directory has the same name as one of the command's options, and Claude Code did not run the command. The message itself includes the fix, so rerun the command with that change. One example of such a fix is writing `./*` in place of `*`:

```
*     becomes     ./*
```

That substitution is an example and not the only possible correction, so apply whichever fix your particular message gives.